Infinite loops, the same error hit again and again, and a failure to recognize when enough information had been gathered to stop: these failures recurred through two years of tests, run roughly every three months on each new frontier model. The person running them was Kay Zhu, CTO of Genspark, who had had the idea on his mind since 2023. What he was testing, per Anthropic's customer story on Genspark, was the ReAct-style agentic loop, where no fixed plan exists and the model chooses every next step.